**The `@tool` contract in the Claude Agent SDK**

An `@tool` function in the Claude Agent SDK for Python has a fixed contract made of three parts: a name, a description and an input schema. What happens inside the function body is not part of that contract, so it makes no difference to the calling model whether the body reads a JSON file or calls an API. Connecting a mock tool to a real service therefore means swapping the body and keeping the signature. In the example below, these lines stay untouched:

```python
@tool(
    "search_knowledge_base",
    "Search the internal knowledge base for articles matching a query.",
    {"query": str},
)
async def search_knowledge_base(args: dict) -> dict:
```